**Grading problems found during diligence**

Deal-breaker, significant and manageable are the three severity levels for problems that surface in due diligence. A problem is logged with its severity plus a description of the finding, the workstream it came from, any mitigant or path to resolution, and its effect on valuation or deal terms. Claude is told to keep these entries as a running red flag list by the dd-checklist skill, which Anthropic includes in the private-equity vertical plugin of anthropics/financial-services on GitHub.